Schwab Advisor Services™ provides custody, trading and the support services of Charles Schwab & Co., Inc. ("Schwab"), which is a member of SIPC. It provides them to independent investment advisors and to Charles Schwab Investment Management, Inc., abbreviated CSIM. This description comes from the disclosures in the Claude marketplace listing for the connector of the same name, which links Schwab Advisor Center® information to Claude.